**`isStartShareScreenWithVideoElement()` in the Zoom Video SDK for web**

`stream.isStartShareScreenWithVideoElement()` tells an app which kind of HTML element to hand to `startShareScreen()`. A true result means a video element, which TypeScript code casts as `video as unknown as HTMLCanvasElement`. A false result means a canvas element. The Zoom plugin's troubleshooting guide says to make this call first, because `startShareScreen()` fails or shows nothing when it receives the wrong element type.

```javascript
if (stream.isStartShareScreenWithVideoElement()) {
  const video = document.getElementById('share-video');
  await stream.startShareScreen(video as unknown as HTMLCanvasElement);
} else {
  const canvas = document.getElementById('share-canvas');
  await stream.startShareScreen(canvas);
}
```